# How the /pre-meeting Skill Builds a Portfolio and Runs Analytics

The `/pre-meeting` skill in Anthropic's Claude for Financial Advisors plugin prepares a client review document. One of its inputs is a portfolio analytics platform, for example BlackRock Advisor Center, where analytics run on a saved portfolio. When a new portfolio has to be built from today's holdings, the skill gives Claude these steps.

1. **Resolve the positions.** Every holding goes through the platform's security search before anything is keyed. The whole set is passed in one batched call, not one call per ticker.
2. **Sort the resolutions.** A position that comes back `unique` proceeds by its CUSIP, the security identifier that the payload uses. One that comes back `ambiguous` or `none` is never guessed and never silently dropped. Claude offers the advisor a proxy security that the advisor names, or explicit exclusion with the portfolio total visibly adjusted down by that position's value, and says which it is proceeding with.
3. **Build the payload as the platform's own tool documents it.** Positions carry a 9-character CUSIP. Weights are fractions that sum to 1.0 against a per-account value. An account uses weights or market values, never both. The save waits for the advisor's agreement.
4. **Run the reads.** Once the saved portfolio exists, Claude runs the allocation, risk, scenario and fund-health reads.
5. **Benchmark the risk read** to the closest model that the allocation read returns. That call gives tracking error and the active contribution behind it.
6. **Fold the results into Portfolio Review.** They appear there as three labelled pieces: **Volatility & risk drivers**, **Stress test impact** and **Allocation vs. closest model**. They never form a trailing section, and a read that didn't come back is omitted alone. Fund-health ideas and risk flags go into Talking Points in plain English.